**404 right after a config change**

*Yesterday everything worked. Today I edited our settings file, and the Go SDK for the Claude API gives me an `*anthropic.Error` with `StatusCode` 404. Is the API down?*

An outage isn't what 404 indicates. In the Go SDK, that status points to a bad model ID or a bad resource, so start with the model string in the file you edited. The Claude API labels this `not_found_error`, and its common causes are an unknown endpoint or a model that is not found or not available to your organization. A correctly typed ID can therefore still produce it. Retrying won't help, because 404 is not retryable. Service trouble shows up as 500 (`api_error`) or 529 (`overloaded_error`) instead.